A tool result that is not parsed correctly is a common issue in programmatic tool calling on the Claude API, where Claude writes code that calls a developer's tools inside a code execution container. Claude deserializes the results in that code, so the fix has two parts. First, the tool must return string data that Claude can deserialize. Second, the tool description should clearly document the output format.